# Troubleshooting: messages when deleting a Claude Code background session

These messages can appear when you delete a background session, either by pressing `Ctrl+X` twice on its row in agent view (`claude agents`, research preview) or by running `claude rm <id>`. They concern the session's worktree, the isolated directory where it edits files.

**Claude Code refuses to delete the session.** Read the message and follow it. Unpushed commits in the worktree are one cause, and pushing them before you delete is how you keep them.

**`worktree kept because session <id> also uses it`.** A second session shares the worktree. Your deletion went through and the row left the list, but the worktree remains with its uncommitted changes. Wait for the other session to finish, commit and push what you need, then delete that session as well.

**`Worktree not removed`.** Removal didn't finish, whether Claude Code or your `WorktreeRemove` hook was doing it. Push any commits, copy out files you want, then follow the message.

**`files that weren't checked against a repository`.** This comes from `claude rm`. Files remain in a worktree directory that sits outside any git repository or that a `WorktreeCreate` hook manages. Copy out what you want to keep, then clear the directory:

- In every case, you can remove the directory yourself and run `claude rm <id>` again.
- With no `WorktreeCreate` hook managing the directory, `Ctrl+X` twice on the row discards the files.
- With a managing `WorktreeCreate` hook and a `WorktreeRemove` hook, `Ctrl+X` twice tries removal through your hook.
- With a managing `WorktreeCreate` hook and no `WorktreeRemove` hook, manual removal followed by `claude rm <id>` is the only route.